**Q: Our team uses Zoom Whiteboard a lot. I heard the Zoom Plugin for Claude has a separate connector just for that. True?**

Yes. The partner-built Zoom Plugin in Anthropic's `knowledge-work-plugins` repository includes a connector named `zoom-whiteboard-mcp`, which serves Whiteboard-specific MCP workflows. It is one of three bundled MCP servers that give Claude live tool access, alongside `zoom-mcp` and `zoom-docs-mcp`. Its endpoint is:

```
https://mcp-us.zoom.us/mcp/whiteboard/streamable
```

The connector expects a bearer token in the `ZOOM_WHITEBOARD_MCP_ACCESS_TOKEN` environment variable, and the plugin's example fills that variable with a placeholder for a Zoom user OAuth access token.